The founder of a meeting-notes product built on Claude Fable 5.2 is updating her sales FAQ for business buyers. She has read that some companies can run the model without stored prompts and wonders whether she can list that for her own customers.

She can list it only under terms agreed with Anthropic. The limited-time zero data retention (ZDR) option for Claude Fable 5.2, Fable 5.1, and Fable 5 goes to eligible customers for their own internal business applications. Separately, certain products built on Claude may extend the ZDR option with these models to their own eligible business customers, under terms that the product and Anthropic agree on. Anthropic is working to broaden product support over time.

By default, prompts and completions for these three models are retained for at least 30 days. Anthropic may also modify or withdraw the ZDR arrangement, including in response to misuse.